Three people are ready to try your Linked billing app on Claude Platform (beta) before it's live. Collect the email address of each one's Claude account first. Then select the app on the Claude Console's OAuth apps page and look under **Who can link** on the **Settings** tab. Enter one address, click **Add**, and do the same for the other two. Click **Save changes** after the last address. The place where these addresses go is the **Test users** list.